**Several answer attempts in one query**

Nadia monitors a Python agent that drafts feature plans as JSON. Her alerts fire on any failed tool result, and some queries trigger one even though they finish with a good plan. The same tool name also shows up more than once in those runs.

She is seeing the retry in the Claude Agent SDK's structured outputs. When `output_format` (`outputFormat` in TypeScript) is set, the agent returns its answer by calling a tool named `StructuredOutput`, which Claude Code adds to the session. If the submitted object doesn't match the schema, the `tool_result` carries `is_error: true` instead of the text `Structured output provided successfully`, and the agent calls `StructuredOutput` again. One query's stream can therefore hold several such calls. Nadia moves her alert to the result message, where the subtype `error_max_structured_output_retries` means no valid output remained after multiple attempts. She also treats `is_error` being `true` or an absent `structured_output` as failure.